Download a Claude-generated file and Get generated-file metadata are the Compliance API endpoints for files that the assistant created through tool use in a Claude Enterprise chat. Both accept every ID listed in a message's `generated_files` array. The download path differs by one segment from the path used for an ID in `files`:

```
/v1/compliance/apps/chats/generated-files/{id}/content
/v1/compliance/apps/chats/files/{id}/content
```

The first line serves `generated_files` IDs, and the second serves `files` IDs.